**Q: File limits or required formats for the document drop in Claude for Manufacturing onboarding?**

The intake prompt in the plugin's `onboarding` skill accepts any number of files in any format. It opens with: "Drop in whatever you have from this list — any count, any format. I'll read through them and only ask what they don't answer." Rather than asking vaguely for paperwork, it names exact documents under four headings: production and maintenance data, quality, quoting and commercial, and plant setup. It closes by saying that anything else you think is relevant is fine too, so files outside the four groups are also welcome.